A values file that worked on an older Google Kubernetes Engine (GKE) cluster gets copied to a brand-new Standard cluster for a job-posting writer. Helm reports success, and then the agent's sandboxes can't look up any hostname.

The older cluster used kube-dns without NodeLocal DNSCache. That is the only DNS setup for which the `cma-sandboxes` Helm chart, which runs a pod per Claude Managed Agents (beta) session, needs no top-level `gke` setting. New Standard clusters need the setting by default, and Autopilot clusters need it too. On a new Standard cluster with the default setup, the omission doesn't stop the install, which is why nothing looked wrong at first.

The fix is to add the `gke` entry to `cma-values.yaml`. For that default setup, kube-dns with NodeLocal DNSCache, it takes the form `gke: {dns: nodeLocalCache, kubeDnsUpstreamIP: <address>}`.